A visual token is the unit in which Claude processes images: one patch of 28×28 pixels. The cost of an image is `⌈width / 28⌉ × ⌈height / 28⌉` visual tokens, with each division rounded up. By that formula a 200x200 px image costs 64 tokens, and a 1000x1000 px image costs 1,296 tokens.